**Order and side effects when retiring `managed-settings.json`**

An admin who wants to stop deploying Claude Code managed settings shouldn't delete them from computers at the start. The file, MDM profile, or registry policy stays in place while its settings are entered in the Enterprise Admin Console, and it is removed only once sign-in from Claude Code is on. A value entered for Claude Code can also affect Claude Desktop, and needs checking against that app. This is because both products use the fields on the console's **Desktop 3P** pages.